**Q: We've restricted plugin marketplaces in Claude Code. How do I also stop people from passing `--plugin-dir` on the command line?**

Turn on `disableSideloadFlags` in Claude Code managed settings, the policy that every machine in your organization reads:

```json
{
  "disableSideloadFlags": true
}
```

The `--plugin-dir` flag loads a session-only plugin, and this setting blocks that flag. A developer who runs `claude --plugin-dir ./x` on a machine with the policy sees Claude Code exit with a message naming `disableSideloadFlags`, which tells them which setting rejected the command. The key can sit in the same policy as your `strictKnownMarketplaces` allowlist, `extraKnownMarketplaces` and `enabledPlugins`.